# Design note: session layout for a Claude Code Remote Control server

The Claude Code command `claude remote-control` runs a server on your machine that creates sessions for claude.ai/code and the Claude app. Several flags decide how those sessions are laid out and whether they can be brought back, and they constrain one another.

**Isolation.** `--spawn <mode>` accepts three values:

| Mode | Behavior |
| - | - |
| `same-dir` | Sessions share one copy of your files, so their edits can conflict. This is the default when no mode is saved. |
| `worktree` | Every on-demand session receives its own git worktree. It needs a git repository or a `WorktreeCreate` hook. |
| `session` | Exactly one session is served and additional connections are rejected. It is set at startup only. |

**Concurrency.** `--capacity <N>` caps concurrent sessions, with a default of 32. It cannot be used with `--spawn=session`.

**The first session.** By default the server pre-creates one session in the current directory so that you have somewhere to type immediately. Under `worktree` mode this session remains in the current directory, and only the on-demand sessions are isolated. Passing `--no-create-session-in-dir` skips it, but stopping the server then archives its sessions and nothing can be resumed.

**Resuming.** On Claude Code v2.1.200 or later, `-c` or `--continue` restores the session that the last server in this directory started with, and `--session-id <id>` restores one specific session. The two exclude each other, and neither can accompany `--spawn`, `--capacity`, or `--create-session-in-dir`. A launch command and a resume command therefore differ:

```bash
claude remote-control --spawn worktree --capacity 4
claude remote-control --continue
```